**Remove caching if the stopwatch shows nothing?**

*Ran timings on our Claude API classifier with and without prompt caching. Short prompt, no difference. Rip it out?*

Don't decide that from the timings. On a short prompt, caching can save a lot of money while the time it saves is too small to measure, because the speedup grows with the amount of prompt that is cached and there's little here to skip. Your result says one thing: for this workload, prompt caching is not a latency lever, so stop counting it among your speed improvements. Keeping or dropping it is now a cost question. Look at what it does to the bill, choose on that basis, and search elsewhere for seconds.